A code-review bot that resends a long repository context with every call can run into its input-token rate limit during busy stretches on the Claude API. When that context is served from a warm cache entry, it stops weighing on the limit for most models, which leaves room for more requests. The feature responsible is prompt caching: cache reads are exempt from input-token rate limits, except on Haiku 3.5. Preventing the entry from expiring during quiet periods thus pays off twice, in a smaller bill and in more work done under the same limit.